A veterinary clinic chain runs an appointment-summary agent on Claude Managed Agents, which is in beta under the header `managed-agents-2026-04-01`. One of its helper scripts calls Claude directly from the agent's cloud sandbox. When the call is refused, the developer regenerates the key and rechecks the host list, and both turn out to be correct.

Neither check could have found the cause. The Claude API rejects some calls because they come from a cloud sandbox with `limited` networking, even when the key is valid and `api.anthropic.com` is an allowed host. A fresh key from the same organization changes nothing about that. To keep such a call working, the developer moves it out of the sandbox. Before December 14, 2026, the API still accepts many of these calls, so any others in the clinic's scripts should be moved ahead of that date.